**`kms:EncryptionContext:anthropic:org_uuid`**

`kms:EncryptionContext:anthropic:org_uuid` is the organization check in the workspace-limited `AllowAnthropicCMEKCrypto` statement, part of an AWS KMS key policy for Anthropic's customer-managed encryption keys (CMEK). It uses the `StringEquals` operator and appears next to the condition that lists workspaces. Replace `<ORGANIZATION_UUID>` with your Anthropic organization ID:

```json
"StringEquals": {
  "kms:EncryptionContext:anthropic:org_uuid": ["<ORGANIZATION_UUID>"]
}
```